**Safe retry logic for interrupted streams on message threads**

*Designing retries for a flaky mobile network. A streamed continue request dies before `message_stop`. Would resending duplicate the turn or corrupt things?*

Resend the same continue request first. With Claude API message threads (beta, `message-threads-2026-08-12`), that retry may be refused with `thread_already_continued` or `thread_continue_in_flight`. The reason is timing: your connection might have dropped while the server was still generating, or after it had saved the response.

On either error, replay the full conversation in a new create request. Replaying your exact copy is safe.

One exception applies. If the dropped stream used a strict tool or a JSON output format, don't continue the thread. Start a new one that leaves out the response and ends with your last message.